An agent whose searches come back empty and whose fetches return no pages may be running into its environment's network rules. In Claude Managed Agents, limited networking governs the web search and web fetch tools too. The quickstart configuration for the beta Anthropic Terraform provider avoids the empty results by setting `enabled = false` for `web_search` and for `web_fetch`. Its environment uses limited networking and lacks the setting that those tools would need, `allowed_hosts`.